**New to the Zoom Meeting SDK on Linux here. Where do I put the meeting number, password and my bot's name, and can it come in with the camera off?**

All of that goes in the struct `JoinParam4WithoutLogin`. The Linux reference in the partner-built Zoom plugin (anthropics/knowledge-work-plugins) shows these non-token fields:

```cpp
UINT64 meetingNumber;               // Meeting number
const zchar_t* userName;            // Display name
const zchar_t* psw;                 // Meeting password
const zchar_t* vanityID;            // Personal link name
const zchar_t* customer_key;        // Customer key
bool isVideoOff;                    // Start with video off
bool isAudioOff;                    // Start with audio off
```

The meeting number is a `UINT64`, the bot's display name goes in `userName`, and the password field is abbreviated `psw`. A `webinarToken` field, also `const zchar_t*`, carries a webinar token. To start without video use `isVideoOff`, and `isAudioOff` does the same for audio. Types may differ across SDK versions, so confirm them in the headers.